**What triggers `lapsed`, exactly?**

*New here. I assumed `lapsed` is just a timer running out on an attestation.*

It reflects a mismatch. An attestation on the Security posture page is saved against a check result or a control's value, and a `lapsed` activity in the Compliance API's Activity Feed means that the check result or the control's current value now differs from that one. Nobody needs to have touched a setting: the current value can change when Anthropic rewords it, for example.

Two limits apply. Attestations of manual controls never get a `lapsed` activity. And not every change that could end an attestation produces one, so a control with no `lapsed` activity may still have had such a change.